Suppose a spreadsheet was given a sublabel, and an organization's blocklist holds only the parent label's GUID. The upload won't match, as the file names just the applied sublabel. For label rules in Claude Enterprise Inference hooks (beta file checks), each sublabel's GUID has to be on the list. The AI security server compares those GUIDs with every `label_id` among up to 16 Microsoft Purview entries in `labels` and denies when one matches, keeping in mind that the list may be incomplete. That comparison is the handling for a file frame whose `sensitivity_labels.type` is `found`.